**Can code discover where a default fallback will go?**

Only in part. Which refusal category `fallbacks: "default"` sends to which model isn't published through the Models API, but the set of models allowed to take over is. To read that set, call `beta/models` with a `server-side-fallback` beta on the Claude API, Claude Platform on AWS or Claude Models on Google Cloud (Anthropic managed). A `fallback-credit` beta by itself won't make the data appear. The field to read is `beta_model_info.allowed_fallback_models`.